As a team makes more artifacts (dashboards, calculators and other things described to Claude), the most useful ones can get harder to find. An admin can fix this by moving them to the top, for example those that new hires should see first. Even work that a creator didn't add can be promoted by owners, admins and people they choose, except when that creator has switched off "Show on Explore." This is how featuring works on a company's Explore page in Claude.